**Q: I'm new to this. What credential do I need to read my organization's Claude usage and cost reports, and can I just paste it into my script?**

The Usage & Cost Admin API requires an Admin API key. You get it from the Claude Console, and you can recognize it by its format, `sk-ant-admin...`.

Don't paste it into the script. Three practices apply to this key: store it in an environment variable, rotate it regularly, and never commit it to version control. A key written into a source file would end up in your repository along with the code.

In Python, read it at run time instead:

```python
import os

api_key = os.getenv("ANTHROPIC_ADMIN_API_KEY")
```

`ANTHROPIC_ADMIN_API_KEY` is the variable name that the Claude Cookbook's Python example uses.